A wine-label scanning app retired its old tasting-notes pipeline, and the team assumed the pipeline lost its Claude access when the engineer who set it up was removed from their Claude Console organization. A stray scheduled run then completed without any error.

The pipeline authenticates with a service account key. A service account (`svac_...`) is a non-human identity, and its keys act as that identity. Removing the user who created such a key leaves the key working. What makes service account keys stop working is archiving the service account itself, so the team should archive the account behind the pipeline, after checking that no live system relies on its other keys.

If the team scripts service account management through the Admin API, those endpoints accept only an access token with the `org:admin` scope, sent in the `authorization: Bearer` header.